# Payload gallery: pictures, documents and toolset results for Claude

Each sample is a `tool_result` block, the unit an application sends to the Claude API in a `user` message to answer a `tool_use` block. Base64 data is shortened.

**A custom tool returns a picture.** The image sits in the `content` list with a base64 source.

```json
{
  "type": "tool_result",
  "tool_use_id": "toolu_01",
  "content": [
    { "type": "text", "text": "Floor plan, level 2" },
    { "type": "image", "source": { "type": "base64", "media_type": "image/jpeg", "data": "/9j/4AAQSkZJRg..." } }
  ]
}
```

**A custom tool returns plain text as a document.** The source type is `text`, and `data` holds the words themselves.

```json
{
  "type": "tool_result",
  "tool_use_id": "toolu_02",
  "content": [
    { "type": "text", "text": "Room rules" },
    { "type": "document", "source": { "type": "text", "media_type": "text/plain", "data": "Maximum 12 people." } }
  ]
}
```

**A computer use member returns a screenshot.** Calls to members of the computer use and browser use toolsets carry `toolset_name` (`"computer"` or `"browser"`) along with a `name` such as `screenshot` or `navigate`, and code picks the handler from both values. The result repeats `toolset_name`; leaving it out gets the result rejected.

```json
{
  "type": "tool_result",
  "tool_use_id": "toolu_03",
  "toolset_name": "computer",
  "content": [
    { "type": "image", "source": { "type": "base64", "media_type": "image/jpeg", "data": "/9j/4AAQSkZJRg..." } }
  ]
}
```

The `document` block from the second sample cannot be used in a member result, since members are limited to `text` and `image` blocks.

**A browser use member returns its output.** The result echoes `"browser"` as `toolset_name` and may include one `browser_state` block in addition to its text and images. For the tab-management members, that `browser_state` block is the entire content.